# Design Note: Rolling Out Claude Code Cost Controls on a Team or Enterprise Plan

**Scope.** An organization's Claude Code cost controls follow from its access route: a Claude for Teams or Enterprise plan, the Claude Console, or a cloud provider. This note covers the first route. Some developers may still authenticate through the Console or a cloud provider, where usage is billed per token to the organization. Each developer is metered by the sign-in method they used.

**Admin tooling.** Spend is visible in the spend report in org analytics, and it is capped through spend limits in admin settings. For per-user reporting, use the spend report CSV. The Enterprise Analytics API is a further option on Enterprise.

**What members see.** Usage credits let people work past the plan's usage limit, and `/usage-credits` behaves according to role:

- A member with billing access gets **Organization settings > Usage** in the browser. A Pro, Max or Ultra subscriber gets the claude.ai **Settings > Usage** page instead.
- A member without billing access who types the command in a foreground terminal session can be asked to confirm, after which a request goes to the admins. Repeating the command while that request is pending sends no duplicate, and a new request is possible once an admin dismisses the old one.

**Version baseline.** Before v2.1.211, requests were sent without confirmation, and before v2.1.222 a dismissed request blocked new ones. Self-serve Enterprise organizations, Enterprise trials and Enterprise organizations billed through AWS Marketplace need v2.1.248 or later, because earlier versions answer `Unknown command: /usage-credits`. Standardizing on v2.1.248 or later covers all three cases.